A customer support manager with no legal training has had a customer's data agreement reviewed and now wants to go ahead with the signature so the account can start.

The dpa-review skill in Anthropic's claude-for-legal repository (privacy-legal plugin) adds a check at this point. Before a Data Processing Agreement (DPA) is signed or countersigned, Claude is told to read the `## Who's using this` section of the plugin's configuration file:

```
~/.claude/plugins/config/claude-for-legal/privacy-legal/CLAUDE.md
```

If the Role recorded there is Non-lawyer, Claude asks, "Have you reviewed this with an attorney?" A yes lets the work proceed. A no leads to a brief for the user to bring to an attorney. The skill's instruction is firm: "Do not proceed past this gate without an explicit yes." It treats signing as the consequential act, while review counts as research.